In her first week as a junior analyst, Sofia is told to pull a report from Eulerian, a platform she has never used. She is unsure how to structure the query and would like to simply ask how it works.

The Eulerian Marketing Platform MCP, which connects Claude to a Eulerian Technologies account, has a Documentation feature for this. According to its Claude marketplace listing, users can ask natural-language questions against Eulerian's official documentation to get guidance on report queries and platform usage. The tool list includes these two entries:

```
ask_documentation_account
how_to_query_flat_aggregate_batch_reporting
```

Sofia can ask Claude how to write a query for a flat aggregate report, one of the report types the integration runs, or ask a broader question about using the platform.